**The `claude_file_id` path parameter**

`claude_file_id` is the path parameter of the Claude Compliance API endpoint `GET /v1/compliance/apps/chats/files/{claude_file_id}`, which returns file metadata. It is a string that holds the file's tagged ID, for example `claude_file_abc123`. The parameter is not limited to files found in chat messages: the id of any `project_file` returned by a project's attachments endpoint can be passed in the same position.